**Abo Fles Pane: a companion plugin in the Claude marketplace**

Abo Fles Pane is a plugin listed in the Claude marketplace on claude.com. It adds a pane beside the chat for Abo Fles. The listing calls it a companion of the Abo Fles plugin, which here means an add-on that depends on another plugin: Abo Fles Pane needs the Abo Fles plugin in order to work.

According to the listing, the pane displays five kinds of information. Three of them concern the state of the work: what to do next, what is running, and where the user left off. The remaining two concern consumption, namely what every agent cost and the user's part of the weekly limit. Beyond these displays, the listing says that the pane offers an editor for every setting.

The listing's own description of the plugin reads: "A pane beside your chat for Abo Fles: what to do next, what is running, where you left off, what every agent cost, your part of the weekly limit, and an editor for every setting. Companion of the Abo Fles plugin, which it needs."

Under the heading "What's included", where the listing names the plugin's components, a single item appears. It is the file `register.tsx`, and its component type is given as Hook.